The nightly summarizer at a regional newspaper has been retired, and IT manager Rafael is cleaning up after it. The last item on his checklist is taking the job's machine identity out of the newsroom's Claude workspace.

Rafael needs Delete Service Account Workspace Member, one of the Service Accounts endpoints in the Claude API's beta organization API. It uses the DELETE method on the path for a single member:

```
DELETE /v1/organizations/workspaces/{workspace_id}/service_accounts/{service_account_id}
```

He fills in `{workspace_id}` with the newsroom workspace's ID and `{service_account_id}` with the ID of the summarizer's service account. The Get and Update endpoints share this path, so the method decides which operation runs. The request must carry an OAuth access token with the `org:admin` scope, from `ant auth login --scope org:admin` or a workload identity federation rule. Admin API keys are not accepted for this deletion.